# How to get a Zoom Meeting SDK Linux bot into a meeting

These steps follow the transcription bot pattern in "High-Level Scenarios for Meeting SDK Linux", a guide in the partner-built Zoom plugin of Anthropic's knowledge-work-plugins repository.

**1. Initialize the SDK.** Fill an `InitParam` with the web domain, turn logging on, choose heap memory mode for raw audio data, and pass the structure to `InitSDK`. The guide calls this step stable across versions.

```cpp
InitParam init_params;
init_params.strWebDomain = "https://zoom.us";
init_params.enableLogByDefault = true;
init_params.rawdataOpts.audioRawDataMemoryMode = ZoomSDKRawDataMemoryModeHeap;
InitSDK(init_params);
```

**2. Authenticate.** Generate a JWT from your SDK credentials, place it in an `AuthContext`, create the auth service and call `SDKAuth`. This step is also marked stable.

```cpp
AuthContext auth_ctx;
auth_ctx.jwt_token = getJWTToken();  // Generate from SDK credentials
CreateAuthService(&auth_service);
auth_service->SDKAuth(auth_ctx);
```

**3. Join.** Set `userType` to `SDK_UT_WITHOUT_LOGIN`, then supply the meeting number, a user name and the password through `withoutloginuserJoin`. Here the guide warns you to check your SDK version for the exact field names.

```cpp
JoinParam join_param;
join_param.userType = SDK_UT_WITHOUT_LOGIN;
auto& params = join_param.param.withoutloginuserJoin;
params.meetingNumber = meeting_number;
params.userName = "Transcription Bot";
params.psw = meeting_password;
meeting_service->Join(join_param);
```

**4. Before calling `Join`, confirm any token field.** The join parameters can also carry a token, but the field depends on the version, so verify that it exists before assigning it. An OBF token goes in `app_privilege_token` in v5.15+, and in `onBehalfToken` in some versions. The alternative is a ZAK token, a different token type, placed in `userZAK`.